**Q: If I ask Claude to follow up with my leads using the lead-triage skill, will the emails go out automatically?**

No. The lead-triage skill, part of Anthropic's Small Business plugin in the GitHub repository anthropics/knowledge-work-plugins, lists this first among its approval gates, the rules that limit what Claude does on its own: "Never send an email. Draft only; owner sends from their inbox."

After ranking the leads, Claude is told to ask "Draft follow-ups for any of these?" and, on a yes, to write one email per selected lead and show the drafts. Sending stays with the business owner. When Mail is unavailable, the skill has Claude hand over each draft in chat as a subject plus body for the owner to paste.